# Worked example: diagnosing a blocked host in a Claude Code cloud session

Priya starts a Claude Code cloud session in the **Default** environment. Dependencies install from a package registry, GitHub operations succeed, and her MCP connector responds. A test that calls her staging host then fails with `ENOTFOUND`.

**Why did the install work?** The **Default** environment uses **Limited** network access with **Allow package managers** checked. Its sessions reach the default allowlist, which covers package registries, cloud provider APIs, container registries, and common development domains.

**Do GitHub and the connector prove that the network is open?** They don't. GitHub operations and MCP connector traffic travel over separate channels, so they can keep working while other hosts are blocked.

**What does `ENOTFOUND` suggest?** In a cloud session or cloud scheduled task, a DNS error like this one, or a `403`, can mean the host is missing from the cloud environment's allowlist. Priya compares the staging hostname with that list and finds it absent, which confirms the block. This response would also have confirmed it:

```text
HTTP 403
x-deny-reason: host_not_allowed
```

The header's absence would not have ruled out a block, since some blocked requests return a `403` without it.

**Is her laptop's network at fault?** No. Cloud sessions and cloud scheduled tasks run in a sandboxed VM, and outbound traffic through the session's network is filtered to the environment's allowlist. The policy does not apply to local CLI sessions. Had she seen a TLS certificate that didn't match the staging host's real one, it would have meant that the proxy enforcing the network policy, and not the destination, terminated the connection.